After moving to the WezTerm terminal, Sam assumed he would have to configure it for Claude Code by hand. He also tends to mistype model names when switching models, and he wants the typo caught when he enters it.

Two Claude Code releases from September 10, 2025 apply. Version 1.0.110 extended the `/terminal-setup` command to support WezTerm, so Sam can run it from a Claude Code session in that terminal:

```
/terminal-setup
```

Version 1.0.111, dated the same day, made the `/model` command validate provided model names. A name that Sam supplies to `/model` is therefore checked. Running `claude --version` shows whether his installation has reached 1.0.111, the later of the two releases.